Having no material to share does not prevent a trial run, because Claude can invent the input itself. A request such as "Make up a realistic input for my [name of your skill] skill and show it to me. Then use the skill on it." produces an example to work on. People who do have their own material can use that instead. Either route works for testing a skill, the set of written instructions Claude opens for a matching job.